**Which credential belongs in `app_key`**

A developer filling in the JWT for a Zoom co-browsing session has to choose a value for the `app_key` claim, and the correct one is the SDK Key, written as `app_key: "SDK_KEY"`. That same key is also embedded in the CDN URL that loads the Zoom Cobrowse SDK. Choosing the API Key here is a common mistake, according to the `zoom-cobrowse-sdk` skill in the partner-built Zoom plugin (anthropics/knowledge-work-plugins). API Keys are meant for optional REST API calls and are not used in the JWT at all.